**Held-back test slice**

A held-back test slice is a group of eval cases set aside until hill-climbing on a Claude-powered app has finished. It belongs to the optional three-way split for large sets, roughly 150 cases or more. During the loop, a separate validation slice is scored each round and selects the winning version. Because test plays no part in that choice, the final number it yields is untouched by round selection. Most evals don't justify the extra bookkeeping.